**Q: I'm about to draft my first notebook for the Claude Cookbooks. What principles should guide it?**

The cookbook-audit skill in anthropics/claude-cookbooks, which reviewers use to audit notebooks, lists seven core principles:

1. **Practical focus**: show how to accomplish specific tasks with working code.
2. **Problem-first framing**: lead with the problem and the value delivered, not the machinery.
3. **Builder's perspective**: write from the user's point of view, solving real problems.
4. **Agency-building**: help users understand why approaches work, not just how.
5. **Transferable knowledge**: teach patterns and principles that apply beyond the specific example.
6. **Critical thinking**: encourage users to question outputs, recognize limitations and make informed choices.
7. **Learning contracts**: state learning objectives upfront, then map back to them in the conclusion.